**Q: Am I right that I don't have to expose a port or endpoint to the internet to run the self-hosted Docker sandbox demo from claude-quickstarts?**

Yes. The demo in `managed-agents/self-hosted-sandboxes/docker` of Anthropic's claude-quickstarts repository exposes nothing to the internet. Work reaches your hardware because the host asks for it: the poller, `ant beta:worker poll`, long-polls the API for managed-agent sessions queued in the self-hosted environment. When it claims one, its `--on-work` script starts a short-lived Docker container for that session. The poller is launched by `./start.sh`, which you leave running so that it keeps polling the environment for sessions.